A Python maintainer reading Anthropic's Long-Horizon Coding Agent Demo notices that plain print statements in one script come out with timestamps and land in a log file, while the same statements in another script do not. She wants to know why they differ.

ONBOARDING.md in the archived repository anthropics/riv2025-long-horizon-coding-agent-demo gives the reason. The class `LoggingManager` in `src/logging_utils.py` wraps `print()` in `claude_code.py`, adding timestamps and writing to a log file. That wrapping applies only within the agent session loop. It does not apply in `bedrock_entrypoint.py`.

In the entrypoint, the guide says to use the `logging` module, because `print()` is not captured by CloudWatch when running in AgentCore:

```python
logger = logging.getLogger("agent.entrypoint")
# Use: logger.info("...") NOT print("...")
```

She relies on the wrapped `print()` only inside the session loop and calls `logger.info()` in `bedrock_entrypoint.py`.